**Having Claude write the CLAUDE.md for you**

You don't have to write a project's CLAUDE.md by hand from a blank page. Claude Code can produce this Markdown memory file, which it then reads at the start of each session, on request. In a project that doesn't have one yet, the command that makes Claude generate it is `/init`:

```
/init
```